**Does turning on async tools make all of my tools run in the background?** *I have one slow tool and one instant lookup, and I assumed both need a "running" reply first.*

Your code chooses per tool. The Python program in Anthropic's async tool loop tutorial for the Claude Messages API branches with `match call.name`:

- `run_tests`, the slow tool, starts its work in the background and immediately gets a result with `"status": "running"`.
- `list_packages`, the quick tool, immediately gets its final result, even while the tests are running.
- `wait` is answered after the other calls.
- Any other name gets a failed result:

```python
{
    "type": "tool_result",
    "tool_use_id": call.id,
    "content": f"Unknown tool: {call.name}",
    "status": "failed",
}
```

Your instant lookup can be handled like `list_packages`.